**`GetWeatherInput`, field by field**

`GetWeatherInput` is the handler input struct of the weather tool in Anthropic's example for the Claude Go SDK's tool runner, a beta helper that executes tools Claude calls. `Location` is its only required field, with its description in a separate `jsonschema_description` tag. `Unit` is optional, carries `omitempty`, and lists `celsius` and `fahrenheit` as enum values.

```go
type GetWeatherInput struct {
	Location string `json:"location" jsonschema:"required" jsonschema_description:"The city and state, for example, San Francisco, CA"`
	Unit     string `json:"unit,omitempty" jsonschema:"enum=celsius,enum=fahrenheit,description=Temperature unit"`
}
```